Tomasz has postponed deciding how freely staff at his university department may share Claude workflows, fearing that a wrong choice will mean a cleanup later. In Claude Enterprise, most settings behind the customization posture (the rule for who creates, shares, and scales skills, plugins, and projects) are freely reversible. A change applies from that point on, with no undo work. Direction matters, however. Loosening is free, since members simply gain room to build and share. Tightening needs deliberate care because two settings treat existing content in opposite ways. Turning off "Public projects" reaches what already exists and makes public projects private, and they stay private if it is turned back on. A stricter Publishing setting leaves already published items in the organization library until an Owner removes them. Tomasz should plan for both before tightening.